**How data can leave through a URL in a message**

A web address can deliver data to the site it points at. This matters when untrusted messages reach a session on a self-hosted Claude Managed Agents server: if one includes an image or document by URL, the Claude API is able to fetch it wherever it is hosted. Disabled web tools offer no protection, since URL-sourced content falls outside the server's web and MCP settings. Check such URLs ahead of forwarding the message.